**Q: If other models can't use Claude Opus 5.6's reasoning, should I strip those blocks from the history to keep things tidy?**

Keep them. Thinking blocks written by Claude Opus 5.6 don't carry over to other models, and the API drops them from requests to other models, so you don't need to remove them yourself.

Stripping them costs you something later. If the conversation returns to Claude Opus 5.6, the model can read its own blocks, provided that you kept sending the full history.

This differs from Claude Opus 5.5, whose thinking blocks carry over to several other models. Code built around Claude Opus 5.5 may assume that the next model sees the earlier reasoning, and that assumption doesn't hold for Claude Opus 5.6's blocks.